An auction-price tracker for used cameras still runs its trend-chart reader on Claude Opus 5 at `low` effort, the setting that trades intelligence for cost. The developer has postponed upgrading because she expects a newer model to cost more. Anthropic's Chartography runs (100 chart-reading questions on Claude Managed Agents) showed the opposite at the same `low` effort:

| Model at `low` | Score | Cost per chart |
| --- | --- | --- |
| Claude Opus 5.5 | 68.7 | about $0.03 USD |
| Claude Fable 5.1 | 62.5 | $0.15 USD |
| Claude Opus 5 | 49 | $0.16 USD |

Opus 5.5 scored highest and cost least of the three, so it is the upgrade to test on her own charts. The scores compare only with each other, and run-to-run spreads reached up to 10 points.